**Can I hardcode a single beta value for discounted refusal retries, when customers run our app against whichever cloud they buy Claude from?**

Yes: hardcode `fallback-credit-2026-07-01`. It enables fallback credit, the beta that bills a retry after a refusal as if the conversation had been on the second model from the start. That header is listed for every supported platform: the Claude API, Claude Platform on AWS, Amazon Bedrock, Amazon Bedrock (bedrock-runtime), both Google Cloud offerings (Anthropic managed and Google managed) and Microsoft Foundry.

Send it twice, once on the first Messages API request and once on the retry, and put the refusal's `fallback_credit_token` on the retry. A shared header doesn't make the model lists identical, so check the model for each platform.